A junior developer at a coworking company sees an unfamiliar request from Zoom at his new notification endpoint. It describes no meeting and carries only a short token, and he does not know what to send back.

That request is Zoom's `endpoint.url_validation` event, and the `ingestWebhook` example in the Zoom plugin from anthropics/knowledge-work-plugins answers it before any other handling. It reads `plainToken` from the payload, computes the HMAC-SHA256 of that token using the webhook secret, and encodes the result as hex to produce `encryptedToken`. Both values go back as JSON:

```ts
if (req.body.event === 'endpoint.url_validation') {
  const plainToken = req.body.payload?.plainToken;
  const encryptedToken = crypto.createHmac('sha256', secret).update(plainToken).digest('hex');
  return res.json({ plainToken, encryptedToken });
}
```

In the example this branch returns ahead of the signature check, and other events continue on to verification and queueing.